**Q: I'm new to equity research and have been asked to look at how companies are governed and how their leaders are paid. Does Pinegap's Claude plugin have anything on that side?**

Five of the 18 tools listed for the Pinegap plugin have names that point to governance and management. Two refer to proxies: proxy-review and proxy-voting. A third, red-flag-governance, names governance directly. The other two concern the people running a company: executive-bios and management-compensation-drivers, the second of which refers to management pay. Pinegap is an AI-powered equity research platform, and its listing in the Claude marketplace gives these tools by name.